**The Claude button on a connector's authorization server**

The Claude button is the control that lets a person sign up or sign in to a product with their Claude account. It belongs to signing in with Claude, a beta option for remote MCP connectors that have a Verified listing in the connector directory. The connector's authorization server can display the button in two places. The first is the login page, where the button is required. The second is an optional page that answers requests carrying `idp_hint=claude`, the parameter that Claude sends when someone chooses to sign in with Claude.